**Q: Does compacting an agent's conversation history really save many tokens, or is it marginal? I'd like actual numbers.**

A Claude Cookbook tutorial published November 24, 2025 measured it with the Anthropic Python SDK's automatic context compaction, which swaps the conversation history for a summary once token usage crosses a threshold. A customer service agent worked through 5 support tickets twice. Without compaction, the run consumed 208,838 total tokens, of which 204,416 were input. With compaction, it compacted twice and consumed 86,446 total tokens, of which 82,171 were input. The saving came to 122,392 tokens, a 58.6% reduction, and all five tickets were still completed. Output barely changed (4,422 versus 4,275 tokens), so nearly all the gain was on input. For Opus 4.6, the tutorial recommended server-side compaction instead.